The merged Cowork-and-chat Claude experience, in which Claude Cowork and chat share one entry point, has different availability by plan. On Pro, Max, and Ultra plans it is available on web, desktop, and mobile, although it rolls out in stages and reaches accounts at different times. On Team and Enterprise plans, it is available where Chat and Cowork unified is turned on.